**Q: Can a Claude Code plugin hook up gopls? I'd like Claude to see compiler errors and jump to definitions in our Go code.**

Yes. In a Claude Code plugin, that job belongs to an LSP server, a language server that supplies Claude with diagnostics and code navigation for one language. You declare it in `.lsp.json`, placed at the plugin root. For Go, the file looks like this:

```json
{
  "gopls": {
    "command": "gopls",
    "args": ["serve"],
    "extensionToLanguage": {
      ".go": "go"
    }
  }
}
```

The entry runs `gopls` with the `serve` argument, and `extensionToLanguage` maps files ending in `.go` to the `go` language. Note that LSP servers have their own file, separate from `.mcp.json`, which holds MCP servers.